Hana, a product designer, knows exactly which issue tracker her team uses and wants Claude linked to it. Her coworker Leo has no particular tool in mind and only wants to see what is on offer. Both have opened the Claude Connectors directory, the list of connectors that link Claude to outside apps and services.

They start the same way: if **Discover** is shown, they select it. Hana then enters the tracker's name in the search box. Leo looks through the categories instead. Either route ends with selecting a connector to open its page.

While browsing, Leo notices a label on every entry. Each listing in the directory carries either a Verified label or a Community label, so he can see which of the two applies before he opens or connects anything.